**Q: I'm new to administering Claude for M365. After it decides which version of a feature to show someone, does it report that back anywhere?**

Yes. The add-in asks `claude.ai` which features to show, and in every deployment it then sends a usage event for each feature variant it showed. Usage events from Claude for M365 go to Anthropic's server at `pivot.claude.ai`, which passes them on to Anthropic's event logging service.

A second report exists for users signed in with a Claude account. In that case the add-in also sends each variant it showed directly to Anthropic, together with the organization ID.